Two requests landed on Mei's desk. Every engineering channel in Slack should let Claude restart the shared test server unimpeded, while only the payments channel should let it run one migration script.

Claude Tag's auto mode allow rules, sentences that pre-approve an action so the permission checker doesn't stop it, cover both through inheritance. Rules set on a workspace or on the **Slack** page, the organization-wide root, carry down to the channels beneath, the way custom instructions stack. A channel's own rules add to the inherited ones and never replace them.

Mei can put the restart rule on the engineering workspace, knowing it reaches every channel there. The migration rule goes on the payments channel's own page, which pre-approves it without changing any other channel. Payments then has both rules. Each allowed action runs without in-the-moment approval, so both sentences should stay narrow.